A head of product gets call feedback from three regions and can't add it up. One region reports "onboarding friction," another "slow setup," and a third sends a differently shaped document altogether. A sales lead in one region has already tuned the `/call-summary` skill in Claude Cowork, the Sales plugin skill that clusters call transcripts into themes with counts and quotes.

Sharing that customized skill addresses the mismatch. Once customized, `/call-summary` carries the sales lead's taxonomy of theme names, her segment splits and her brief format. She shares it with teammates, and anyone on the CS or sales team can run it on their own calls. Product then hears the same theme names from every region.